**Q: Strange one: we shared a Slack channel with another workspace in our Enterprise Grid, and now our access rule rejects Claude Tag's tokens from it. What happened?**

The agent ID may have changed. When a channel is shared with another workspace in your Enterprise Grid, or stops being shared, the agent ID in its Claude Tag identity tokens can change. That ID ends the token's subject (the `sub` claim) in Federated agent access, so a rule pinned to the old subject stops matching the channel's tokens. A rule on your **Subject prefix** alone keeps matching, because every one of your agents' subjects starts with it:

```text
wimse://identity.anthropic.com/org/<your organization ID>/agent/
```